An on-call engineer at a ticketing startup wants one operations agent with uneven rules: the server judges file work, a person approves every shell command, web access stays off, and GitHub calls stop interrupting her.

A single Claude Managed Agents definition can mix permission policies. `auto` has the server evaluate each call, `always_ask` pauses for approval, and `configs` entries override a toolset's `default_config`:

```json
{
  "name": "Ops Agent",
  "model": "claude-opus-5-6",
  "mcp_servers": [{ "type": "url", "name": "github", "url": "https://mcp.example.com/github" }],
  "tools": [
    {
      "type": "agent_toolset_20260401",
      "default_config": { "permission_policy": { "type": "auto" } },
      "configs": [
        { "name": "bash", "permission_policy": { "type": "always_ask" } },
        { "name": "web_fetch", "enabled": false },
        { "name": "web_search", "enabled": false }
      ]
    },
    {
      "type": "mcp_toolset",
      "mcp_server_name": "github",
      "default_config": { "permission_policy": { "type": "auto" } }
    }
  ]
}
```

The `mcp_toolset` grants access to the server named `github` in `mcp_servers`. Its default is `always_ask`, which should stay unless the user asks for fewer approvals, as she did. On an MCP toolset, `auto` lets calls to a third-party service run with no one reviewing them.